A reviewer auditing an agent host asks what happens when a confined program labels its blocked actions with a name the host never issued. Could arbitrary text from inside end up in a report unaltered?

The Anthropic Sandbox Runtime stores each violation under an attribution key, which is the wrapped command string or a `commandId` passed to `wrapWithSandbox`. Its README states that the carriers of that key are writable from inside the sandbox, so a key that no wrapped command used can appear.

When a key was not registered by any invocation of the current process, the runtime reports it sanitized and cut to the key length of 100 characters. The reviewer can note that an unfamiliar, shortened label on a violation may be such a key, written by the sandboxed process.